An infrastructure team at an insurance software vendor scripts its provisioning. One developer is writing code that talks directly to the Anthropic API that registers a tunnel's signing authority, and wants to know what the request must carry.

The API in question is Anthropic's tunnel certificate API, part of MCP tunnels in Claude Enterprise. The setup component of the tunnel stack uses it to add its certificate authority (CA), the authority that signs the proxy's server certificate. This API is in beta.

Code that calls it with a setup token, the Owner-created credential for adding, viewing, and revoking a tunnel's CAs, has to send this header:

```
anthropic-beta: mcp-tunnels-2026-06-22
```

The header is required, so the developer adds it to every tunnel certificate API call that the script makes with the setup token.